**`match` in Update Bundle Domain**

`match` is the optional body object of the Claude API's beta Update Bundle Domain endpoint that says which requests a Claude Tag Bundle Domain covers. A Bundle Domain is a Bundle's network rule. The object has four optional fields: `hosts`, `methods`, `path_patterns`, and `ports`. Any field that is sent must hold the whole list of values, and any field left out is unchanged.

```json
{
  "match": {
    "hosts": ["example.com"],
    "methods": ["GET", "HEAD", "OPTIONS"],
    "path_patterns": ["^/docs(/|$)"],
    "ports": [443]
  }
}
```